**Showing a token to a remote service**

Yuki, a contractor building a booking agent for a chain of clinics' front desks, has the address of a hosted tool service and an access token. There is no local program to hand the token to, so she wonders how it travels.

For HTTP and SSE servers, the two remote transports for MCP (Model Context Protocol), the Claude Agent SDK takes authentication in the `headers` field of the server configuration. Yuki reads the token from an environment variable and sends it as a bearer token. In TypeScript:

```typescript
const options = {
  mcpServers: {
    "secure-api": {
      type: "http",
      url: "https://api.example.com/mcp",
      headers: {
        Authorization: `Bearer ${process.env.API_TOKEN}`
      }
    }
  },
  allowedTools: ["mcp__secure-api__*"]
};
```

Because the server's key is `secure-api`, the entry `mcp__secure-api__*` allows all of its tools. An SSE server uses the same `headers` field with `type: "sse"`.